A developer who already has a Messages API tool loop, where Claude requests a tool call and the program runs it and returns the result, knows the pattern for driving a desktop. The difference is that some results come back as images of the screen. Exporting a PDF from a desktop app might take seven actions: `screenshot`, `left_click`, `type`, `left_click`, `screenshot`, `left_click`, `screenshot`. Claude chooses each one, the program performs it, and the exchange repeats until the work is finished. That cycle is the computer use loop.